**From query text to a merged, sorted result list**

A hybrid RAG (retrieval-augmented generation) query in Python has four steps: gather results from every index, record where each document ranks in each system, score the documents with Reciprocal Rank Fusion (RRF), and return one merged list in sorted order. Ranks come from `enumerate`, as in the loop `for rank, (doc, _) in enumerate(results):`. Claude Academy's "Claude with Amazon Bedrock" course places this logic in the `search` method of its `Retriever` class, where `k` defaults to 1 and `k_rrf` to 60:

```python
def search(self, query_text, k=1, k_rrf=60):
```